**An artifact was edited over several turns. How do I fetch the text as it stood at one particular turn?**

Use that turn's `version_id`. In the Claude Enterprise Compliance API, each revision shows up in the assistant message's `artifacts` array with a new `version_id` under the same stable `id`. Download artifact content takes the `version_id`, not the `id`.

The response is a JSON object, unlike the binary stream from the file content endpoint. Its `content` field is exactly that version's text, and `title` and `artifact_type` describe the artifact. To verify it, call Get artifact metadata: its `size_bytes` and `md5` are computed over the UTF-8 encoding of the text, so compare them with `content` and not with the whole response body.